A landscape-design firm hosts its plant-sourcing agent on Claude Managed Agents. The developer once built a tool loop on the Messages API with Claude Opus 5.6, where a token allowance kept long jobs in check, and she goes looking for the same setting here.

That setting was a task budget, a beta feature that gives Claude an advisory token total for a whole agentic loop through `output_config.task_budget` and the `task-budgets-2026-03-13` beta header. It isn't available in Claude Managed Agents. The way to cap spend in Managed Agents is a session budget, whose amount is expressed in cents: "500" means $5.

Claude Code and Cowork don't offer task budgets either, so moving the sourcing work to one of those products would not bring the setting back. Task budgets are used through the Messages API with a supported model.